Getting the What-to-Expect Memo to a prospect can go two ways in Anthropic's Claude for Financial Advisors plugin. An advisor with no connected email, or one who prefers to send it themselves, receives the file `what-to-expect-compliance-redraft.md`. An advisor with email connected is offered a drafted message built on the compliance-reviewed memo, sees its complete subject and body, and must explicitly approve it before anything goes out. Automatic sending is prohibited, as is sending the draft from before the compliance review. The prospect-intake skill lists this as Step 6, which is not required.